Technical design questions inside the scope of the Model Context Protocol (MCP) Inspector V2 Working Group are settled by consensus of the group, while approving a WG Member is up to WG Member sponsors. Scheduling meetings, ranking proposals by priority, and triaging or closing an in-scope SEP (a numbered MCP item such as SEP-2149) need no such consensus, though the SEP decisions require a documented rationale. Those autonomous decisions belong to the WG Leads.